Comic collectors send a cataloguing app two things: snapshots of covers and price guides saved as PDFs. The developer wrote one upload check for both, using a size cap he made up, and he cannot predict what a large cover photo will cost.

The Claude API documents these inputs separately. Images sent to Claude must fit the supported formats and size limits, which are on the Vision page along with resolution, token cost and code examples: `https://platform.claude.com/docs/en/build-with-claude/vision.md`. PDF handling has its own capabilities, limits and examples at `https://platform.claude.com/docs/en/build-with-claude/pdf-support.md`.

He splits the check in two. Cover photos are validated against the formats and size limits from the Vision page, and he uses its resolution and token cost details to estimate spending. Price guides are validated against the PDF limits. His invented cap is removed.